Debug logs from a podcast transcription tool used to show the Claude key masked out. The home-made filter that did the masking matched on the header name `X-Api-Key`, and after an Anthropic SDK upgrade it no longer finds anything to mask.

The key has moved. Anthropic SDK and `ant` CLI releases for Claude API version `2026-10-21` send it in a different header:

```text
# Before
X-Api-Key: <key>

# After
Authorization: Bearer <key>
```

Point the log filter at `Authorization`, then search the program for any other code that reads `X-Api-Key`, such as middleware or test stubs, and update that too. The same review applies to infrastructure: a proxy or gateway that reads or sets `X-Api-Key` must switch to `Authorization`. If it can't be changed, the alternative is to have the client send the key in `X-Api-Key` itself. The Claude API accepts either header.